**IAuthServiceEvent in the Zoom Windows Meeting SDK**

`IAuthServiceEvent` is the interface from which an authentication listener class derives in the Zoom Windows Meeting SDK. The example listener in the Zoom plugin for Claude, `MyAuthListener`, overrides `onAuthenticationReturn(AuthResult ret)`, `onLoginReturnWithReason`, `onLogout`, `onZoomIdentityExpired` and `onZoomAuthIdentityExpired`. It leaves `onLoginReturnWithReason` empty, noting that it is not used for JWT (JSON Web Token) auth. A sixth override, `onNotificationServiceStatus`, is compiled only under `#if defined(WIN32)`:

```cpp
#if defined(WIN32)
void onNotificationServiceStatus(SDKNotificationServiceStatus status, 
                                 SDKNotificationServiceError error) override {
    std::cout << "[AUTH] Notification service status: " << status << std::endl;
}
#endif
```